**The `--with skills` option of `claude plugin init`**

`--with skills` is an option for `claude plugin init`, the Claude Code shell command that writes a starter plugin under `~/.claude/skills/`. Adding the option makes the command scaffold a skill in the plugin's `skills/` directory, so you don't have to create that one by hand:

```bash
claude plugin init my-tool --with skills
```

In a plugin, `skills/` holds one `<name>/SKILL.md` directory per skill. `skills` is one of several values that `--with` accepts.